**Finding plugin files that Claude Code skips**

Some unsafe links and paths inside a plugin's folder are passed over when Claude Code loads the plugin, behavior introduced in version 2.1.325 on November 13, 2026. A plugin author who wants to learn whether a folder contains such paths can see them reported by running `claude plugin validate`, which was updated alongside the loading change.